The `cma-filesync` image comes from the release archive of self-hosted Claude Managed Agents, and on Kubernetes it is needed when the Files API is used to copy files in and out of sandboxes. In such a deployment, sandbox pods can't start if the image is missing. Each upgrade therefore includes building `cma-filesync` from the new archive and pushing it.